# Triage notes: is this Claude Code tool message a real failure?

Messages from Claude Code's built-in tools fall into three groups.

## Not a failure

In the PowerShell tool on Windows, `Error: Exit code 1` from `where.exe` means nothing matched, and from `fc.exe` or `diff.exe` it means the files are different. `robocopy` codes 1 through 7 describe an outcome such as files copied; 8 or higher marks a failed copy.

A `PARTIAL view` notice from the Read tool means a whole-file read went over the token limit. Claude has the first page, and the notice says how much arrived and how to continue with `offset` and `limit`.

## Blocked, with another route

When a whole file is over 256 KB, or an `offset` or `limit` read exceeds the token limit, Read returns an error that suggests reading a portion or searching with Grep.

Files with an extension that Read treats as binary, such as `.zip`, `.heic`, `.parquet`, or `.xlsx`, are refused, and the error points to a skill for the format or a shell command. An `@`-mention of one hands Claude only the path.

## Needs action from you

`pdftoppm is not installed` on a page-range PDF read calls for poppler-utils: `brew install poppler` on macOS, `apt-get install poppler-utils` on Debian and Ubuntu, or a poppler build with `pdftoppm` on `PATH` for Windows and other platforms.

Read shows Claude PNG, JPEG, GIF, and WebP images but refuses any image above 128 MB. A large screenshot may also be downscaled; if Claude misses fine detail, have it crop the area, for example with ImageMagick via Bash, and read the crop.